Sofia's service sometimes asks Zoom to begin streaming and then waits, and at other times a host turns streaming on without her code expecting it. Zoom's notification has to lead to a connection in both cases.

In the Zoom plugin's RTMS (Real-Time Media Streams) bot example, from a partner-built Claude plugin, the handler for `meeting.rtms_started` reads `uuid`, `signaling_url`, `media_url` and `session_key` from `event.payload.object`. It then looks in `pendingConnections`, a Map of waiters keyed by meeting UUID. When a waiter exists, it is resolved and removed; otherwise the handler calls `connectToRTMS` directly.

```javascript
const rtmsInfo = {
    meetingUuid: event.payload.object.uuid,
    signalingUrl: event.payload.object.signaling_url,
    mediaUrl: event.payload.object.media_url,
    sessionKey: event.payload.object.session_key
};

const waiter = pendingConnections.get(rtmsInfo.meetingUuid);
if (waiter) {
    waiter.resolve(rtmsInfo);
    pendingConnections.delete(rtmsInfo.meetingUuid);
} else {
    connectToRTMS(rtmsInfo);
}
```